Placement matters when a custom Agent Skill is uploaded to Claude Platform. The file holding the `name` and `description` YAML frontmatter has to appear either at the upload root or directly inside one folder that encloses everything. A path two folders deep meets neither condition. That file is `SKILL.md`, and the directory made up of it and any supporting scripts or resources is called a Skill bundle.